The `/standup` skill in Anthropic's Engineering plugin (knowledge-work-plugins repository on GitHub) includes directions for when a chat connector is available, written in the skill as the placeholder `~~chat`. Claude is told to scan the chat tool for relevant discussions and decisions, and to flag any threads that need the user's response. This happens as part of generating the user's daily standup update.